**`audience`, `claims` and `subject_prefix` in rule matching**

These three settings of a Workload Identity Federation rule on Claude Platform are each tested against the JWT:

- `audience` must appear exactly in `aud`. When `aud` is an array, one element has to match exactly.
- Each key in the `claims` map is compared with the top-level claim of the same name.
- `subject_prefix` is compared with `sub`, case-sensitively. A trailing `*` makes it a prefix match, and any other value is an exact match.